**On call tonight, and two 400s mention web search in our Claude agent's logs. How do I map each message to its cause?**

Both are `invalid_request_error` responses to a Messages API follow-up sent while a web search call was waiting, which happens when Claude calls the search in parallel with a tool your code runs.

- ``but no `web_search` tool was provided``: the follow-up's `tools` no longer defines the search tool. Send the same `tools` array as in the previous request.
- ``was found without a corresponding `web_search_tool_result` block``: text or other content came after your `tool_result` blocks, ending Claude's turn before the search ran. Remove that content.

If you build alerts on these strings, note that they are the web search versions. Other server tools put different names in the messages.